**Q: Our team is using Amazon Bedrock through `bedrock-mantle`. I assumed `Anthropic\Bedrock\Client` handles everything Bedrock in PHP. Is that right?**

No, `bedrock-mantle` has its own class in the Anthropic PHP SDK: `Anthropic\Bedrock\MantleClient`. You create it with the constructor and pass your AWS region as the named argument `awsRegion`:

```php
use Anthropic\Bedrock\MantleClient;

// $region holds your AWS region
$client = new MantleClient(awsRegion: $region);
```

The class that you had in mind, `Anthropic\Bedrock\Client`, is the client for Amazon Bedrock through `bedrock-runtime`, which is the `InvokeModel` API. Both classes live in the `Anthropic\Bedrock` namespace, but they are set up differently. The `bedrock-runtime` client uses `::fromEnvironment()` or `::withCredentials()`, while the `bedrock-mantle` client uses `new MantleClient(awsRegion: ...)`.